**A session that opens in Normal after a Claude Desktop update**

After updating Claude Desktop, you may find a Code tab session displaying its transcript in the Normal view mode even though you had chosen something else. This happens to sessions left on a mode that belongs to older releases of the app. Versions earlier than 1.46388.1 include that extra option among their transcript view modes, where it is called Summary.